**Q: Quick one. When `/code-review` comments on lines 5-6 of a file, which lines should the link cover?**

Lines 4 through 7. The `/code-review` command in the code-review plugin (anthropics/claude-plugins-official) tells Claude that a code link in an inline comment should provide at least 1 line of context before and after, centered on the line being commented on. The case of lines 5-6 is the command's own example: adding one line above and one line below gives a range that starts at line 4 and ends at line 7. Because the instruction says "at least 1 line," one line on each side is the minimum, and a link covering only lines 5 and 6 would fall short of it.